Holding the bucket brings duties and a few surprises, and the customer should hear about them from the company that serves them. Spotting and answering Safety Cases is the customer's work. Extra time has to be requested from the company within the 7-day response period. Fresh objects can be slow to arrive in storage. On Claude Platform, the company's system prompt, tool definitions, MCP server definitions and output schemas stay out of their Transcripts. These are the four things to pass along once an Enterprise Frontier Safeguards workspace is linked to that customer.